Thirteen tools make up the ocean shipment and container tracking plugin that the Claude marketplace lists as Terminal49. Grouped by the verb that opens each name, they are:

- **get:** `get_container`, `get_container_route`, `get_container_transport_events`, `get_shipment_details`, `get_supported_shipping_lines`
- **list:** `list_containers`, `list_shipments`, `list_tracking_requests`, `list_parties`
- **search:** `search_container`, `search_docs`
- **track:** `track_container`
- **summarize:** `summarize_containers`

Together these groups are the full tool list shown on the Terminal49 page on claude.com.